A junior banker ran find-and-replace on a revenue figure, sent the deck up, and was told a footnote still showed last year's number. It was written differently, so the search skipped it.

The deck-refresh skill, part of the pitch-agent plugin in Anthropic's anthropics/financial-services repository, tells Claude to look for every form one value can take. Its illustrative examples use $485M:

| Variant | Example |
|---|---|
| Scale | `$485M`, `$0.485B`, `$485,000,000` |
| Precision | `$485M`, `$485.0M`, `~$485M` |
| Unit style | `$485M`, `$485MM`, `$485 million`, `485M` |
| Embedded | "revenue grew to $485M", "a $485M business", axis labels |

The skill describes a deck with `$485M` on slide 3, `485` on slide 8's chart axis and `$485.0 million` in a footnote on slide 15. That is three instances of one number, and find-replace misses two of them. Claude is expected to catch all three.